`target` is the part of a Claude API Workload Identity Federation (WIF) rule that names the Anthropic service account for a matched Kubernetes identity. The rule matches the pod's identity, written `system:serviceaccount:<namespace>:<service-account>`, and maps it like this:

```json
"target": {
  "type": "service_account",
  "service_account_id": "svac_..."
}
```

On the Kubernetes side, the pod's `ANTHROPIC_SERVICE_ACCOUNT_ID` variable holds an `svac_...` ID, while `ANTHROPIC_FEDERATION_RULE_ID` holds the `fdrl_...` ID of the rule.